**I swapped my model string to Claude Opus 5.6 and now get a 400 error. Isn't a model upgrade just a one-line change?**

Not always. A Messages API request that succeeds on your current model can fail with a 400 error on Claude Opus 5.6 when the model ID is the only thing you changed. The new model has its own request rules. For example, it accepts only the `auto` and `none` types for `tool_choice`, and `messages` must not end with a prefilled assistant turn. Work through the migration checklist for the model you are leaving. Anthropic's Claude Opus 5.6 migration guide applies to Messages API code. If you run agents with Claude Managed Agents, use the separate steps for moving an agent to a new model.